**Setting up an embedder in GoodMem: do I have to look up the endpoint and vector dimensions myself?**

For models in its registry, the GoodMem plugin works those out for you. The plugin has a built-in registry of 79 models, made up of 29 embedders, 34 LLMs and 16 rerankers. Given a model identifier, the registry auto-infers the provider type, the endpoint and the dimensionality. GoodMem's listing in the Claude plugin marketplace says this reduces manual setup. One of the listing's example prompts names just the provider and the model: "Create an embedder using OpenAI text-embedding-3-small".